A developer choosing an effort level for a Claude API request might assume that letting Claude determine when to think is one of the effort options, next to `high`. It is not. Effort concerns the number of tokens spent on an entire response. Having Claude determine per request whether to think is selected through the thinking type, and that type is named `adaptive`.